**`continue_unthreaded`**

`continue_unthreaded` is a value of `unsupported_request_behavior`, an option set when creating the SDK thread helper for Claude API message threads (beta). It covers the case where a continue request returns a 404 even right after a replay, meaning a resend of the full conversation in a new create request. The API might be unable to store that conversation, for example a very large one. With this value the helper sends the conversation without `thread`. Without it, the helper replays on every turn.